**What stays constant when an MCP extension changes stage**

Moving between the Experimental, Beta and Stable stages alters several things for a Model Context Protocol (MCP) extension, including which protocol changes are allowed and what implementers can expect. Its unique name is unaffected by such a move. That name has the form `{vendor-prefix}/{extension-name}`, is called the extension identifier, and is the same at the new stage as it was at the old one.